**Questions and Answers: What Claude in Slack Sees and Posts**

Claude in Slack is the app, introduced by Anthropic in October 2025, that adds Claude to a Slack workspace. These answers cover its reach and the user's control over its output.

**Can Claude read a channel that I cannot open myself?**
No. Claude in Slack accesses only the channels and conversations that you have permission to view, and existing Slack permissions continue to apply in full.

**Does that limit it to public channels?**
It does not. Claude can search private channels as well as public ones, provided that you have access to them.

**If I ask for help in a public thread, does Claude's answer go straight to my team?**
Claude writes its response as a private draft first. You can read it, change it or ask Claude to regenerate it, and then decide to share it with the team.

**Which privacy settings govern Claude when I use it inside Slack?**
Anthropic says that the security standards and privacy settings of your Claude account carry over to Claude in Slack.

**What decides how long the Slack conversations are kept?**
Your organization's retention policies apply to Slack conversations, along with its security settings.